Setting `max_tokens` as high as 300,000 in a Claude Message Batch (Messages API requests processed asynchronously) is possible through a beta, on supported models only. Neither Claude Opus 5.6 nor Claude Sonnet 5.6 qualifies. In the Claude Java SDK, the batch goes through `client.beta().messages().batches()`, with `BatchCreateParams` from `com.anthropic.models.beta.messages.batches`, and the outer builder names the beta `output-300k-2026-03-24`.

```java
client.beta().messages().batches().create(BatchCreateParams.builder()
    .addBeta("output-300k-2026-03-24")
    .addRequest(BatchCreateParams.Request.builder()
        .customId("long-report")
        .params(BatchCreateParams.Request.Params.builder()
            .model(supportedModel)
            .maxTokens(300000L)
            .addUserMessage("Write a detailed report on climate change impacts")
            .build())
        .build())
    .build());
```